A cost code that is mistyped, or that doesn't exist in an organization's finance systems, won't be caught by Claude on those grounds, because Claude doesn't check the codes attached to projects against those systems. The control that an owner does have is to restrict users to a list instead of letting them enter their own text. That list is the "Predefined values only" option in project tags, available in beta on Claude Enterprise plans, and it narrows the choices without verifying them.